`dispatch` is the Headless 360 tool that the `crm-autopilot` skill in Anthropic's small-business plugin uses for the one Salesforce write the owner approved. Headless 360 is the server that connects the skill to Salesforce. The tool runs as the signed-in owner, so the skill cannot bypass that user's own access. A field the owner cannot edit in Salesforce cannot be edited through the skill either. The skill tells Claude to report the resulting error as an access limit and not as a plugin failure.